**Walkthrough: collecting model answers for an evaluation set**

An evaluation script has a list of test questions and needs one answer per question, stored under the question's label. With Claude's Message Batches API in the Anthropic Python SDK, the work falls into three stages: `create` submits the requests, `retrieve` is polled until processing ends, and `results` delivers the outcomes. Here `client` is an `anthropic.Anthropic()` instance, and `eval_requests` is a prepared list of batch requests whose `custom_id` values are the question labels.

```python
import time

message_batch = client.messages.batches.create(requests=eval_requests)

while True:
    batch = client.messages.batches.retrieve(message_batch.id)
    if batch.processing_status == "ended":
        break
    print(f"{batch.request_counts.processing} requests in progress")
    time.sleep(60)

answers, unanswered = {}, {}
for result in client.messages.batches.results(message_batch.id):
    match result.result.type:
        case "succeeded":
            msg = result.result.message
            text = next((b.text for b in msg.content if b.type == "text"), "")
            answers[result.custom_id] = text
        case "errored" | "canceled" | "expired":
            unanswered[result.custom_id] = result.result.type
```

The middle stage checks once a minute and leaves the loop when `processing_status` equals `"ended"`. Until then, `request_counts.processing` gives a progress figure.

In the last stage, `result.custom_id` links every item to its original question, so it serves as the dictionary key. The two cases between them cover all four outcome types. For a success, the message lives at `result.result.message`, and the `next(...)` expression picks the first content block whose type is `"text"`, yielding an empty string if none exists.

`match/case` requires Python 3.10 or later. On an earlier version, the same branches are written with `if/elif`.